# Where a Claude Code hook's output goes

A hook is a shell command that Claude Code runs on a lifecycle event. Three hooks show three uses of a command's output.

**Text for Claude.** A `SessionStart` hook with the matcher `compact`, placed in the project's `.claude/settings.json`, runs after compaction summarizes the conversation. Its plain stdout joins Claude's context:

```json
{"hooks": {"SessionStart": [{"matcher": "compact", "hooks": [{"type": "command", "command": "echo 'Reminder: use Bun, not npm. Run bun test before committing. Current sprint: auth refactor.'"}]}]}}
```

A command with dynamic output works too; `git log --oneline -5` supplies recent commits.

**A record on disk.** `ConfigChange` tracks settings or skills files that change mid-session, though certain changes skip the hook. The matcher filters by `user_settings`, `project_settings`, `local_settings`, `policy_settings`, or `skills`. Registered in `~/.claude/settings.json` with an empty matcher, this command redirects its output to a file:

```bash
jq -c '{timestamp: now | todate, source: .source, file: .file_path}' >> ~/claude-config-audit.log
```

Editing a settings file in a separate editor during a session should add a JSON line holding the timestamp, source and file path.

**A decision for Claude Code.** A `PermissionRequest` hook runs just before a permission prompt and can answer it with JSON on stdout. In `~/.claude/settings.json`, with the matcher `ExitPlanMode`, the following command approves the tool that Claude calls when a plan is ready and it asks to proceed:

```bash
jq -c '{hookSpecificOutput: {hookEventName: "PermissionRequest", decision: {behavior: "allow", updatedInput: .tool_input}}}'
```

Because the matcher names that single tool, all other prompts are unaffected.